**Need starting values for my pruning config: `keep` and `interval`?**

*Those are my own variable names. It's a computer use loop with prompt caching on, and the model doesn't have preserved thinking.*

Start with keeping the last three screenshots and pruning every 25 turns. The long interval is deliberate: it makes you remove several screenshots in one go. Dropping one screenshot per turn would invalidate the prompt cache on every single turn.

Shorten the interval in one situation. If your screenshots exceed the stricter width and height limit that the Claude API applies to requests with more than 20 images, prune often enough to stay at 20 or fewer. On models with preserved thinking, use on-demand compaction (beta) and avoid pruning.